A general manager has ten minutes before a customer call. She wants to know which of this morning's problems are waiting on her sign-off and which are merely being looked into.

The "Today's actions" section answers that. It is part of the Today panel on the Operations Command Center, the dashboard from the morning-plant-pulse skill in Anthropic's Claude for Manufacturing plugin. Every item lists the issue, its impact, the next step and the owner role. Every item is also labelled as one of three kinds: a decision, meaning it is waiting on an approval; an investigation; or an observation.

She can scan for the items marked as decisions. If nothing is waiting on an approval, the section says so directly with the line *"No decisions waiting today"*.